**Testing a public tool with `curl`**

`curl` can confirm the public path of an MCP server that uses lazy authentication, where Claude calls public tools without sign-in. The request is a `tools/call` with no `Authorization` header, and `-i` prints the status line:

```bash
curl -si http://localhost:3000/mcp \
  -H 'Content-Type: application/json' \
  -H 'Accept: application/json, text/event-stream' \
  -d '{"jsonrpc":"2.0","id":1,"method":"tools/call","params":{"name":"list_products","arguments":{}}}'
```

A correct server answers `200 OK` with the JSON-RPC tool result and no `WWW-Authenticate` header. The URL and the tool name `list_products` are sample values to replace with the server's own.